`ANTHROPIC_API_KEY` needs an approval step before it replaces a claude.ai login in Claude Code. If you're also signed in to claude.ai and your LLM gateway credential goes in this variable, do three things before sending a message: set the key and the base URL (`ANTHROPIC_BASE_URL`) in your shell, run `claude`, and approve the key when asked. Until you approve it, interactive sessions and the VS Code extension continue to use your claude.ai login.